`projectAnnualUsage(ytdMinutes, currentMonth)` projects full-year minutes in the minutes-calculation guide of the partner-built Zoom plugin (anthropics/knowledge-work-plugins). It adds the year-to-date minutes to the monthly average multiplied by the months remaining, which is 12 minus the current month. The result carries a confidence label: 'high' from month 6, 'medium' from month 3, and 'low' before month 3. The cost comes from `estimateMonthlyCost`, the guide's tiered calculator.

```javascript
function projectAnnualUsage(ytdMinutes, currentMonth) {
  const monthsRemaining = 12 - currentMonth;
  const monthlyAverage = ytdMinutes / currentMonth;
  const projectedRemaining = monthlyAverage * monthsRemaining;
  const projectedAnnual = ytdMinutes + projectedRemaining;
  
  return {
    ytdMinutes: Math.round(ytdMinutes),
    projectedAnnualMinutes: Math.round(projectedAnnual),
    projectedAnnualCost: estimateMonthlyCost(projectedAnnual),
    monthlyAverage: Math.round(monthlyAverage),
    confidence: currentMonth >= 6 ? 'high' : currentMonth >= 3 ? 'medium' : 'low'
  };
}
```